**Q: The litigation-legal setup wants one sentence on our risk appetite and then some kind of grid. Honestly, we've never written either down. Does it matter what I say?**

The sentence does matter. In Pillar 1 of the in-house path of the `/cold-start-interview` skill (litigation-legal plugin, anthropics/claude-for-legal), the risk appetite answer describes how the company approaches litigation. It feeds `/matter-briefing` and `/portfolio-status`, setting how conservative or aggressive each matter briefing is when calling a matter's risk tier.

The grid is severity × likelihood. The skill offers a default 3×3, with severity bands that use both dollar and non-dollar triggers, plus likelihood bands. If you have no articulated framework, the scripted reply is: "Fair. A lot of counsel don't. Want to sketch now, or leave the default?"